**Q: I've been poking around the Zoom plugin for Claude and saw `build-zoom-bot`. I assumed it was only for recording meetings. Is that right?**

No, recording is one case among several. The `build-zoom-bot` skill, part of the partner-built Zoom plugin in the `anthropics/knowledge-work-plugins` repository, is meant for automation that joins meetings, captures media, or reacts to live session data. Its description names three situations for using it: joining Zoom meetings programmatically, processing live media or transcripts, and combining Zoom's Meeting SDK, RTMS, and backend services. A recorder fits, but so does a bot that joins a call by code or a processor that works on a transcript while the meeting is running.